A game studio wants an agent to walk through its launcher's menus on a 1920×1080 test machine, using Claude's computer use toolset with a standard-resolution-tier model. Who handles the gap between the monitor and the model's image limits?

The application does, in both directions. The Claude API refuses an oversized screenshot or zoom image in a `tool_result` with a validation error, for computer use and browser use alike. First, shrink the capture before returning it: the largest fitting size for 1920×1080 on the standard tier is 1456×819. (The high-resolution tier accepts 1920×1080 as it is.) Second, convert each point Claude returns, since it refers to the smaller image. In Python:

```python
screen_x = x / 1456 * 1920
screen_y = y / 819 * 1080
```

On HiDPI displays, where screenshot pixels differ from logical coordinates, also divide by the display scale factor.